One plant's shift boundary silently applied to another plant is the failure that per-site configuration is meant to prevent, so each site is configured on its own and inherits the shared values. The same structure holds when there is just one site: it gets a site block called `(default)`, which means the first site is read the same way after a second is added. Anthropic's Claude for Manufacturing plugin sets this up through its `onboarding` skill.